**Q: A colleague told me that the Ankra plugin for Claude can only send Ankra's notifications to Slack. Our on-call team lives in PagerDuty, so are we out of luck?**

A: Your colleague is mistaken. The Ankra plugin's `ankra-alerts-webhooks` skill routes Ankra's platform notifications to Slack, Microsoft Teams, Discord, PagerDuty or a custom webhook, so PagerDuty is a listed target. The skill works with two kinds of object. Destinations are the places notifications go, and they are either webhook URLs or bot channels. Routing rules filter the notifications, for example by kind. The skill covers creating both.